Halfway through connecting a university library's catalogue MCP server to Claude, an engineer sees `401` in the proxy log. No librarian has signed in yet, and he is about to tear down the deployment and redo the tokens.

With an MCP tunnel in Claude Enterprise, a `401` before sign-in is normal. The `status` field in the `request completed` lines of `mcp-proxy`, the tunnel stack's proxy, is the MCP server's own response, and servers behind a tunnel must require OAuth.

He should finish the test. A member opens their connector settings in claude.ai, clicks **Connect** on the catalogue's connector to sign in, and asks Claude to use a tool. Within 2 minutes, on Docker Compose:

```bash
docker compose logs --since 2m mcp-proxy | grep "request completed"
```

A `200` or `202` for that call confirms the tunnel. Another status for the call needs investigation.